A Claude Project's knowledge base is the set of material uploaded to that workspace, and everything in it becomes available across all chats within the project. Anthropic's "Skills explained" guide (March 5, 2026) says Claude automatically uses this context to give more informed, relevant responses. When project knowledge approaches context limits, Claude enables Retrieval Augmented Generation (RAG) mode, which expands capacity by up to 10x.